**Q: What are the steps for adding a custom effect with `VideoProcessor` in the Zoom Video SDK for Web?**

`VideoProcessor` is the class that intercepts and modifies video frames before transmission. The Video SDK Web reference in the partner-built Zoom plugin gives four steps for using it:

1. Create a video processor worker. The reference's examples name the file `video-processor-worker.js`.
2. Extend the `VideoProcessor` class.
3. Implement `processFrame()` to modify each frame.
4. Output to an `OffscreenCanvas`.

The skeleton below extends the class and draws each incoming frame to the output; an effect would be drawn after `drawImage`.

```javascript
// video-processor-worker.js
class MyVideoProcessor extends VideoProcessor {
  processFrame(input, output) {
    const ctx = output.getContext('2d');
    ctx.drawImage(input, 0, 0);
    return true;
  }
}
```